Eval cases for one new flow and a whole eval suite come from separate commands in the Claude Code plugin that ships with the open-source Claude for commerce blueprint. When you extend a shopping or merchant agent by a flow, that flow's first cases are written as part of `/add-commerce-flow`. When you need the runner and the replay gate for continuous integration (CI), the command that builds them is `/author-commerce-evals`.